`prefix_diff.py` verifies more when its capture of Claude API requests includes the on-demand compaction request (beta `compact-2026-09-04`). It checks that request's `system` and `tools` against the conversation's. It compares the `system` and `tools` of the adopting request, the first to carry the `compaction` block, against the compaction request. It also checks that the range dropped from the history is the set of messages the compaction request carried.